Reading Monday's automated summary in Slack, Nkechi, a marketing manager, spots a line saying that a campaign brief is waiting on someone. She wants to know who, and she isn't sure whether a scheduled post is something she can answer.

She can. The summary came from a Claude Tag routine, which is standing work that Claude runs on a schedule in a channel. To follow up on any routine post, mention `@Claude` in a reply under it:

```text
@Claude who is the campaign brief waiting on?
```

Her follow-up has two parts: it is a reply under the routine's post, and it includes the `@Claude` mention. The same step applies to every kind of routine post, including standup summaries, weekly digests, pull request updates, and alert investigations.